A data scientist remembers adding a catalog of Claude add-ons some months ago. It has since vanished from Claude Desktop, and she cannot add a new catalog either.

Such a catalog is a plugin marketplace, a place to install plugins from. In Claude for Government, **Let members add plugin marketplaces** lets members add marketplaces and install plugins from them, and it is off by default. While it is off, marketplaces that members added earlier are hidden, which needs Claude Desktop 2.16120.0 or later. It also narrows **Plugin sources** in Claude Code: even under **Any source**, members install only from marketplaces that the **Approved plugin sources** list allows. A tenant administrator or organization owner can turn the switch on under **Integrations** on the admin portal's **Config** page. It applies to Claude Desktop 1.37937.0 or later and to Claude Code.